**Q: Where do the really useful risk notes in a proposal review come from? The pricing math?**

Not in the case that the proposal-builder skill's output template singles out. That template, part of Anthropic's Small Business plugin, points to one note as "the kind of thing that wins jobs" and says it came from the call transcript rather than the pricing, and that no template would have surfaced it.

In the made-up example, a customer named Dana said on the call, "we paid around 8 last time." That past price covered two units, so USD 18,650 for five is consistent with it, yet the headline number is more than double what she remembers. The review therefore suggests that the owner explain the difference in the cover note.